**Q: I already watch `support_contact_mode` in our Claude Compliance API feed. Are there other support contact settings I'd be missing?**

There are two more. Like `support_contact_mode` (the routing mode), they appear as entries in the `updates` array of `claude_organization_settings_updated` activities returned by `GET /v1/compliance/activities`.

- `support_contact_always_include_admins_owners` records a change to the always-include-admins-owners setting. Its `current_value` and `previous_value` are booleans.
- `support_contact_designated_groups` records a change to the designated groups setting. Its `current_value` and `previous_value` are arrays of strings.

The three types use different value shapes: a string from a fixed set for the mode, a boolean and a string array. In all three, the value fields are optional and can be null.